**Making your own color theme for Claude Code**

Changing some of Claude Code's colors does not require building a palette from nothing. You start from one of the built-in presets, given as `base`, and list the color tokens you want to change in an `overrides` map. The `/theme` command creates such a theme during a session, and hand-written JSON works too. A theme preference that reads `custom:<slug>` means one of these custom themes is selected. Each one lives as its own `.json` file in `~/.claude/themes/`.